Priya, a data analyst at a logistics firm, has a new Windows laptop and two command lines copied from a colleague's chat message. She doesn't know which of the two applies to her machine. Both install Claude Code, Anthropic's command-line tool, and the right one depends on the shell she has open, because Windows has a separate install command for PowerShell and for CMD (the Command Prompt).

In PowerShell, she runs:

```powershell
irm https://claude.ai/install.ps1 | iex
```

In CMD, she runs:

```batch
curl -fsSL https://claude.ai/install.cmd -o install.cmd && install.cmd && del install.cmd
```

The two aren't interchangeable. The PowerShell line fails in CMD with `'irm' is not recognized`, and the CMD line run in PowerShell can fail with `The token '&&' is not a valid statement separator`. Priya checks which window she is in before pasting.